A project coordinator moves cards across a board all day and then has to remember to start the follow-up work each time one changes status. She asks whether the change itself could kick things off.

Brainlabs, a media agency, set up exactly that trigger. Anthropic's case study describes it as one of the early customers running Managed Agents inside Notion, in a setup that triggers Claude when work changes state. CTO Ben Vincent explained the mechanism: "We use actions. We get them to look at the Notion boards, and when something is happening it fires off to Claude." This was the newest addition to the agency's deployment, sitting on top of Claude Cowork and its skills library. At the time, the team was also evaluating the Claude Agent SDK for more complex server-side agents that would sit alongside the Notion-hosted ones.